**Three settings for async tools in the TypeScript, Ruby and PHP SDKs**

Async tools on the Claude Messages API let an application answer a slow tool call at once and deliver the real outcome later. A program that does this touches three places in any SDK. It creates a client, here with 10 retries, so that a short API overload doesn't end the loop while a call is still running. It declares the wait tool in `tools`, which Claude calls when it has nothing left to do or say until a result arrives. And it marks the first `tool_result` of a slow call as running.

TypeScript writes the wait tool as a plain object inside an `Anthropic.ToolUnion[]`, and sets `status: "running"` on an `Anthropic.ToolResultBlockParam`:

```typescript
const client = new Anthropic({ maxRetries: 10 });
const tools: Anthropic.ToolUnion[] = [
  { type: "wait_20261101", name: "wait", max_wait_seconds: 600 },
];
```

Ruby looks almost the same. The wait tool is a hash placed in `tools`, and the `tool_result` carries `status: "running"`:

```ruby
client = Anthropic::Client.new(max_retries: 10)
tools = [{type: "wait_20261101", name: "wait", max_wait_seconds: 600}]
```

PHP uses classes for both pieces. The wait tool comes from `Anthropic\Messages\WaitTool20261101`, and the running state is passed as `status: Status::RUNNING` in `ToolResultBlockParam::with(...)`, where `Status` is `Anthropic\Messages\ToolResultBlockParam\Status`:

```php
$client = new Client(requestOptions: ['maxRetries' => 10]);
$waitTool = WaitTool20261101::with(maxWaitSeconds: 600);
```

One rule applies in all three languages: `status` and `is_error` can't share a `tool_result` block. When an SDK helper fills in `is_error` for you, skip the helper and construct the block yourself.